**Which identifier to use as `rate_limit_id`**

Setting a workspace's overrides for a rate-limit group in the Claude API calls for a `rate_limit_id`. The right value is organization-specific: another organization has a different one for the same group, while yours remains stable. It is not the group's own identifier, `group.id`. Take it from the top-level `id` field of the matching entry returned by `GET /v1/organizations/rate_limits`.